Someone who wants a briefing ahead of every meeting and a weekly recap ready on Friday needs an assistant that can see their own calendar, their email and their documents. A direct message with Claude Tag provides this, because Claude reads those personal sources there. This works for people who have their own Claude account in the organization, as long as an Owner hasn't switched direct messages off.